Most engineers at Farid's company never label their Claude Code usage, so reports show a large unassigned share, and reminder emails haven't helped. As administrator, he can set a fallback with `attributionProjectPolicy`, which defines the organization's default claude.ai Project for usage reports. It has no default of its own and requires Claude Code v2.1.305 or later.

The value is an object with one string field, `default`, holding the Project's UUID or ID. It goes in `managed-settings.json`:

```json
{
  "attributionProjectPolicy": {
    "default": "0189c4f2-7d3a-7b1e-9c5d-2f6a8b0e1d34"
  }
}
```

Claude Code sends it unless an earlier source, such as an environment variable or a settings file, has a valid value. The conditions match those of `attributionProject`: claude.ai sign-in, the Anthropic API used directly, no cloud session, and `CLAUDE_CODE_ATTRIBUTION_HEADER` not `0`. The organization needs an Enterprise plan and eligibility for Project tags.